**`budget` on sessions and deployments**

`budget` (C# and Go: `Budget`) is a cost cap in Claude Managed Agents (beta). The recommendation is to set it on each session and each deployment, sized to what you expect a run to cost. Its amount is expressed in cents, so a value of "500" means $5. A webhook alert for sessions that reach their budget is a recommended companion.